**Q: One of our modules came out PROVEN last time we ran verification in the Code Modernization plugin. I take it that result sticks on the next run, and the sign-off gets filled in?**

Neither happens. In the Code Modernization plugin for Claude Code, `modernize-verify` gives each module a verdict of PROVEN, PARTLY PROVEN or NOT PROVEN, and every verdict is computed again from current evidence each time. None is carried over from an earlier run, so the module's verdict on the next run rests on the evidence at that time.

The sign-off stays with you. Anything a person must decide, including open questions, exit criteria and the sign-off, is listed as waiting for a person and is never ticked for you.